**Q: Do I need to track down one doc for XML structuring, another for prompt chaining, and so on? I figured each Claude prompting technique lived somewhere different.**

One page holds them all. Anthropic's "Prompting best practices" covers every prompting technique for Claude, ranging from clarity and examples through XML structuring, role prompting and thinking to prompt chaining. It is the living reference for Claude prompting and the place to start:

https://platform.claude.com/docs/en/build-with-claude/prompt-engineering/claude-prompting-best-practices

That page also carries model-specific tuning guidance for Claude's latest models. Before applying the techniques, have your success criteria defined, some ways to test empirically against them, and a first draft prompt to improve.